An explanation, not a refund, is the right answer when a past-due customer reports being charged $149 twice in Anthropic's agent-sdk-workshop customer-support breakout. The agent reaches it by viewing the account, spotting the `past_due` status and reading the `kb-duplicate-charges` knowledge base article. It tells the customer that a catch-up charge and a current charge are both valid, then writes an internal note that suggests a CSM follow-up on the price-increase complaint. This sequence is the correct handling of ticket T-1050.